**Decision guide: does the Solve Intelligence plugin cover a given patent task?**

Solve Intelligence is a patent plugin for Claude. Three checks against its Claude marketplace listing show whether a piece of work falls within what the plugin describes.

**Check 1: Is the task one that the listing names?** Users can ask Claude, the listing says, to analyse or draft patent documents, to map claims to standards, to conduct legal research, and to find prior art or infringing products. A request to draft a patent document matches this description, and so does a request to look for products that infringe.

**Check 2: Is the material within the stated search coverage?** By the listing's account, searches reach the open web, SEP technical standards, legal texts and case law, and both patent and non-patent literature. A question that depends on case law is within that coverage, as is one that depends on literature other than patents.

**Check 3: Which listed tool names relate to the work?** The plugin has nine tools. If the work concerns law or standards, four carry that subject in their names: `search_patent_law_and_standards`, `grep_patent_law_and_standards`, `list_patent_law_and_standards` and `read_patent_law_and_standard`. The other five are `search_patents`, `search_npl`, `get_patent_content`, `get_patent_search_guidance` and `lookup_patent_search_entities`.

**Applying the checks.** Suppose a user wants Claude to map a patent's claims to a technical standard. The task passes the first check, because mapping claims to standards is named. It passes the second if the standard is among SEP technical standards, which the listing includes in its search coverage. On the third, four of the nine tools are named for patent law and standards.